**Troubleshooting entry: a 400 error after changing the model on a forced tool call**

*What you see.* A Python SDK request to the Claude API worked on Claude Opus 5 and returns a 400 error after the `model` value is changed. The original request was this:

```python
client = Anthropic()

tools = [
    {
        "name": "get_time",
        "description": "Get the current time in a given timezone",
        "input_schema": {
            "type": "object",
            "properties": {"timezone": {"type": "string"}},
            "required": ["timezone"],
        },
    }
]
messages = [{"role": "user", "content": "What time is it in New York and Los Angeles?"}]

response = client.messages.create(
    model="claude-opus-5",
    max_tokens=1024,
    tools=tools,
    tool_choice={"type": "any", "disable_parallel_tool_use": True},
    messages=messages,
)
```

*What to check.* Look at the `type` in `tool_choice`. The types `any` and `tool` depend on forced tool use, in which Claude must call a tool. Paired with `disable_parallel_tool_use` set to `true`, either type yields exactly one tool call. Claude Opus 5 supports forced tool use, which is why the request above succeeds there. A model without forced tool use answers both types with a 400 error.

*How to fix it.* On such a model, change the type to `auto` and keep the flag. The following request shows that shape with `claude-opus-5-6`:

```python
response = client.messages.create(
    model="claude-opus-5-6",
    max_tokens=1024,
    tools=tools,
    tool_choice={"type": "auto", "disable_parallel_tool_use": True},
    messages=messages,
)
```

Apart from the `tool_choice` argument, this is a standard tool use request.

*What changes afterward.* The guarantee is weaker. With `auto`, which is the default type, the flag sets a ceiling of one tool call in each response and does not require a call. Claude can still reply in plain text and call nothing, so code that assumed a `tool_use` block was always present needs a branch for a text-only answer.